The `alt` prop of an `Image` element in a Claude Code mod holds the text shown, dimmed, when the picture can't be drawn. A mod author should write it so that it stands on its own. It replaces the picture in terminals other than kitty 0.28 or later, Ghostty, and iTerm2 3.5 or later. It also shows in other cases, among them a session inside GNU screen, every background session, and a session inside tmux that misses a requirement for drawing there.